**Last four digits instead of the whole number**

Four trailing digits are often enough to point to a card or an account, and Anthropic's recommended prompt text tells a Claude agent to "Use the last four digits where a reference is enough." Complete account numbers, card numbers and government ID numbers are to stay out of files, messages and notes, with one exception: a task that needs them in full. Before including any of them, Claude is told to "Check who will read the result". These three instructions open the "Payments, account numbers, and financial records" system prompt block.